**I'm starting to build on Redis with Claude. Is there a plugin that teaches it good Redis habits, and what does it cover?**

Yes. The Claude plugin marketplace lists one called Redis Development, whose marketplace slug (the short identifier in its page address) is `redis-development`. It supplies Redis development best practices in five areas: data structures, the query engine, vector search, caching, and performance optimization. Its scope is therefore wider than caching alone, since it also takes in how data is structured in Redis, how it is queried, and how vector search is done. The plugin's page is at claude.com/marketplace/plugins/redis-development, and the listing includes a link for viewing the plugin's source.